When a website-testing bot's remote browser tool fails, it attaches a screenshot of the broken page. Those are the pictures the developer most wants Claude (`claude-opus-5-6`) to see, yet they never come through, and a few tiny icons and looping previews disappear as well.

The bot uses the MCP connector, the Messages API's link to remote Model Context Protocol servers, with beta image support under `mcp-client-2026-11-21`. When a tool reports an error, the API always leaves its images out. It may also drop images that are:

- animated
- very small
- too large, or too many
- in a format other than JPEG, PNG, GIF or WebP

A `text` block takes the place of each dropped image, and the response goes on. The tool's author can describe failures in words, and can return a modest number of still images in one of the four formats for successful calls.